**Several scopes, no scope, and Keycloak**

To ask for more than one scope for an agent's MCP access, write them in a single string with spaces between them. To ask for none in particular, omit the value, which leaves the access to the authorization server's rules. Anyone using Keycloak as the authorization server should never omit it. The value in question is `scope` on a vault credential of type `wag`, the credential through which an agent in self-hosted Claude Managed Agents uses workload authorization grants (beta).